# Five wrong assumptions about self-hosted Managed Agents workers

Each claim below concerns the worker, the process that runs tools for a `self_hosted` environment in Claude Managed Agents (beta).

**"It runs in `/workspace` unless told otherwise."** The default is the current directory. Samples use `/workspace`, and Anthropic's cloud sandboxes keep skills and repositories there, but your worker needs `--workdir` (`ant` CLI) or `workdir` (Go SDK: `Workdir`). With any other directory, update the agent's system prompt so Claude can locate skill files.

**"Finished files get uploaded."** The worker leaves them wherever the agent wrote them, typically under the working directory. There is no `/mnt/session/outputs`, and the cloud system prompt's instruction to copy deliverables there is absent.

**"Cleaning up memory directories erases memories."** The worker creates them at claim time and removes them after finishing with the session or stopping gracefully. They are local copies, and the memory store retains its contents. Deletions made by the agent are a separate matter: `memory_sync_deletions` (TypeScript: `memorySyncDeletions`; Go: `MemorySyncDeletions`) on the SDK's `EnvironmentWorker` decides whether they reach the store.

**"Memory syncs every 15 seconds."** Fifteen seconds is the default minimum gap, set by `memory_sync_interval` (TypeScript: `memorySyncIntervalMs`; Go: `MemorySyncInterval`). No timer drives it. The worker checks the interval after each call to a tool that runs in your sandbox.

**"A custom tool is added to the standard set."** `EnvironmentWorker` manages the `AgentToolContext` and uses the standard agent toolset by default. Once you pass a `tools` factory (Go: `ToolsFunc`), its return value is the whole list, and the worker answers nothing else. This Python worker serves only bash:

```python
from anthropic import AsyncAnthropic
from anthropic.lib.environments import EnvironmentWorker
from anthropic.lib.tools.agent_toolset import beta_bash_tool

client = AsyncAnthropic(auth_token=environment_key)
worker = EnvironmentWorker(
    client,
    environment_id=environment_id,
    environment_key=environment_key,
    tools=lambda env: [beta_bash_tool(env)],
)
```